**We came from Claude Haiku 4.5, tried Claude Sonnet 5.6 with low effort plus a "think less" prompt, and it's still too slow. Dropping to Claude Sonnet 5.5. I just keep my old `disabled` setting, right?**

No, change it. Claude Sonnet 5.5 turns thinking off with the type `"between_tools"` instead of `"disabled"`. This applies whether you started on Claude Sonnet 5, 4.6, 4.5 or 4, or on Claude Haiku 5.5 or 4.5. In Python:

```python
client.messages.create(
    model="claude-sonnet-5-5",
    max_tokens=4096,
    thinking={"type": "between_tools"},
    output_config={"effort": "high"},
    messages=[{"role": "user", "content": "..."}],
)
```

You've met the condition for this fallback, since both faster options on Claude Sonnet 5.6 fell short. If you move to Claude Sonnet 5.6 later, remove `"between_tools"`, because that model rejects it with a 400 error.